**`wait` calls and the timing of user messages**

`wait` is the tool that Claude calls, under async tools on the Claude Messages API, when it has nothing to do or say until a running call reports back. Its answer is where Anthropic's recommended instruction to reply to the user goes. A response in which Claude calls other tools instead gives you no such answer to extend. Forward a user message at that point, and the reply often fails to reach your application. When the message isn't urgent, queue it until a response calls `wait` alone or ends the turn.